Six models on one Bedrock list, three on the other, and none on both. The six are Claude Fable 5.1, Claude Mythos 5.1, Claude Fable 5, Claude Opus 5.5, Claude Opus 5 and Claude Sonnet 5.5, on Amazon Bedrock. The three are Claude Fable 5.2, Claude Opus 5.6 and Claude Sonnet 5.6, on Amazon Bedrock (bedrock-runtime). Both lists describe beta support for fallback credit, the Messages API feature whose token lowers the cost of retrying a refused request on another model.